Porting an Azure workload between languages means looking up a new name for the same job: giving the Anthropic SDK the Microsoft Entra token that Workload Identity Federation exchanges for Claude API access. Rust code uses `.identity_token()`, and Go code passes `option.WithFederationTokenProvider()`. In Java the name is `IdentityTokenConfig`, and in C# it is `IdentityTokenProvider`. PHP has the shorter `identityProvider`. TypeScript writes `identityTokenProvider`, and Python writes `identity_token_provider`.